**A message thread's create request with changed `system` or `tools`**

A create request starts a message thread (beta server-side conversation storage) with the full conversation, whether the SDK thread helper or a new tool runner sends it. If `system` or `tools` differ from before, existing `thinking` and `redacted_thinking` blocks become invalid on Claude Fable 5.2, Claude Mythos 5.2, Claude Fable 5.1, Claude Mythos 5.1, Claude Opus 5.6, Claude Opus 5.5, Claude Sonnet 5.6, Claude Sonnet 5.5 and Claude Haiku 5.5, and the request can return a 400. Omitting every such block prevents the error, and the model then replies without that earlier reasoning.